The Maintainer Nomination Checklist in SEP-2148 (MCP Contributor Ladder, created 2026-01-15) lists five requirements that a candidate for Maintainer in the Model Context Protocol project must meet. WG stands for Working Group and IG for Interest Group. The onboarding item may be either completed or scheduled at nomination time.

```
**Requirements:**
- [ ] Member for 6+ months with sustained, high-quality contributions
- [ ] Links to demonstrated leadership in WG, IG, or significant initiatives
- [ ] Evidence of representing MCP's interests above employer/organization interests
- [ ] Deep understanding of MCP vision, roadmap, and design principles
- [ ] Security and governance onboarding completed (or scheduled)
```